After resizing her terminal window, researcher Amara saw overlapping text in Claude Code. She had a long prompt half typed and an hour of conversation behind it, and she was afraid that any key with "clear" in its name would wipe both.

The key she needs is Ctrl+L. In Claude Code's `Chat` context, the main chat input area, it runs `chat:clearInput`. Despite the name, this action forces a full screen redraw while preserving the input and the conversation, so her draft and the earlier messages stay.

A second action, `chat:clearScreen`, is bound to Cmd+K by default and does the same thing as `chat:clearInput`. Anyone on iTerm2 should check how Cmd+K behaves in that terminal before relying on it. Both action names can be mapped to other keys in `~/.claude/keybindings.json`.